Copying a fallback model string from one provider's configuration to another's needs a check first, because the ID must match the provider that the PHP client is connected to. The rule applies to client-side refusal fallback in the Anthropic PHP SDK, where the SDK itself retries refused Claude `->beta->messages` calls on providers that have no server-side support.

```php
$options = ['middleware' => [
    new \Anthropic\Lib\Middleware\RefusalFallbackMiddleware([['model' => 'claude-opus-4-8']]), // use the provider's ID
]];
```

The place to verify is the `'model'` entry handed to `RefusalFallbackMiddleware`. With `MantleClient` or `Foundry\Client`, the retry is the developer's own code.